**`ui.resourceUri` and `ui/resourceUri` (TypeScript Agent SDK)**

`ui.resourceUri` and its older top-level spelling `ui/resourceUri` are keys in a tool's `_meta` on `McpServerStatus`. When an MCP server attaches an MCP Apps UI resource to the tool, one of them holds that resource's `ui://` URI. The application fetches the URI with `readMcpResource()` and renders the resource itself. `_meta` requires Agent SDK v0.3.280 or later and is sent only when the `init` system message's `capabilities` array lists `mcp_tool_ui_meta_v1`.